**Styling a Claude button when inline styles are blocked**

Some sites run a Content Security Policy that disallows inline styles. On such a site, the rules for the Claude Platform OAuth (beta) sign-in or Linked billing button belong in the site's style sheet, copied out of their `<style>` wrapper. A site without that restriction pastes the whole `<style>` block into `<head>`. Either way the rules are the same set, known as Button CSS.

```css
/* One of the Button CSS rules, placed in the site's style sheet */
.claude-button svg {
  flex: none;
  width: calc(20em / 14);
  height: calc(20em / 14);
}
```